**Designing MCP tools for a large API**

When a Model Context Protocol (MCP) server is built for a large API, search+execute is the tool-design pattern aimed at that case, and its alternative is one-tool-per-action. Deciding between these two is the third of five phases in a guided workflow for building MCP servers that work with Claude. That workflow belongs to the `build-mcp-server` skill of the MCP Server Dev plugin.